**Pine Labs One for Claude: an overview**

Pine Labs One is a connector that links Claude to a merchant's authenticated Pine Labs account. It appears in the Claude plugin marketplace under the spelling "Pinelabs one", where it is described as a way to view transactions, settlements, stores, POS (point-of-sale) support and PineAI workflows from a Pine Labs One merchant account.

Much of what the connector offers is viewing. A merchant can look at their own profile, their stores and POS terminals, recent transactions and transaction summaries, settlements, payouts and the status of service tickets. Seeing a payout is different from making one, and the listing draws that line explicitly: "The connector does not initiate payments, refunds, payouts, or transfers of funds."

The connector also lets a merchant take some actions. Support tickets can be raised through it, and it manages three kinds of object: PineAI agents, chat sessions and scheduled business reports. It is therefore inaccurate to call the connector read-only, even though it starts no movement of money.

Two rules govern access. The connection is secured through OAuth, the authorization standard that the merchant's access runs on, and results are scoped to the signed-in merchant account. A question about stores or settlements is answered from the data of whichever merchant account is signed in.